# Troubleshooting the Claude Cookbook Summarization Notebook (Python)

These entries apply to "Summarization with Claude", the Claude Cookbook guide published August 7, 2024.

**An import such as `pypdf` or `seaborn` fails.** The packages have probably not been installed. The notebook expects `anthropic`, `pypdf`, `pandas`, `matplotlib`, `numpy`, `rouge-score`, `nltk` and `seaborn`, all added by one line:

```python
%pip install anthropic pypdf pandas matplotlib numpy rouge-score nltk seaborn --quiet
```

Installing them is not the only prerequisite, since a Claude API key is required too.

**`ValueError: No text block in response`.** This message comes from `get_text(response)`, the helper that collects the text blocks of a Claude API response. Its check looks like this:

```python
text_blocks = [block.text for block in response.content if block.type == "text"]
if not text_blocks:
    raise ValueError(
        f"No text block in response (stop_reason={response.stop_reason}); "
        "if stop_reason is 'max_tokens', raise max_tokens."
    )
```

The response contained no text at all. One cause is that the full `max_tokens` budget was spent on thinking, leaving nothing for the summary. Read the `stop_reason` value printed in the error. If it is `'max_tokens'`, increase `max_tokens` and run the request again.

**The summary describes a sublease, not your document.** The notebook is still reading its sample, a publicly available Sublease Agreement sourced from the sec.gov website:

```python
pdf_path = "data/Sample Sublease Agreement.pdf"
```

Any other PDF can be tested in its place. Import the file into the directory, change `pdf_path` to match its location, and rerun the preparation cells.